Dead stock is meant to be cleared, so an item that is not selling at all stays off the buy list in Anthropic's Small Business plugin. Such an item is reported as a slow mover, with the amount of cash sitting in it, because an absence of sales is a signal to stop purchasing. This zero-velocity rule comes from the `inventory-planner` skill and is repeated by name in the `restock` skill that calls it.